**Security briefing: untrusted input in Claude for Legal dashboards**

*Context.* The dashboard template in Anthropic's claude-for-legal repository has Cowork and Claude Desktop render a dashboard as one self-contained HTML file. The CSS is inline, nothing is loaded from a CDN, npm or other external dependency, charts are inline SVG or Unicode blocks, and a small inline script sorts and filters `<table>` elements marked with `data-sort` attributes. That script is meant to do no other work.

*The threat.* According to the template, "A dashboard the reviewer opens in a browser is a trust boundary; treat it like one." An attacker may control what lands in a cell. On the Excel side that content would execute as a spreadsheet formula, and the formula-injection defense addresses it. In HTML it would execute as browser JavaScript, and escaping is the matching defense.

*What counts as untrusted.* Every value that came from outside the session qualifies: OSS (open-source software) package and license fields from third-party manifests, counterparty contract text, diligence findings, vendor names, matter descriptions, and any string supplied by a user or a VDR (virtual data room).

*Required controls, on every dashboard and every time:*

- Convert `&`, `<`, `>`, `"` and `'` to entities when writing table cells, summary lines, chart labels and tooltip text.
- In the inline sorter and filter, set cell text with `textContent` and never with `innerHTML`.
- Emit no `<script>` block whose contents interpolate untrusted strings.
- Put no untrusted URL into `href` or `src` without checking its scheme. Only `http:`, `https:` and `mailto:` pass.